**We've had a Console Admin API key for ages, and I assumed it could do anything admin-related. Is it enough to manage the IP allowlist for our Claude Console organization?**

It covers half the job. With the beta IP allowlist Admin API, a Claude Console organization can read its list using any of these credentials:

- an access token that has the `org:admin` scope
- a Console Admin API key, like yours
- a personal key or service account key, provided it isn't scoped to a workspace and its linked account holds the admin role

For writes, use an access token. Your existing key suits an audit job that fetches the ranges, but the job that replaces the list with `POST /v1/organizations/ip_allowlist` should authenticate with a token.